A quick look into another workspace doesn't call for changing the default login of the Anthropic CLI (`ant`). Switching with `ant profile activate` would alter the default for later commands, whereas a per-command selection touches only the call at hand. Given a profile (a saved Claude API login) named `staging`, either line below lists models under it once, the first through the `ANTHROPIC_PROFILE` variable and the second through the `--profile` flag:

```sh
ANTHROPIC_PROFILE=staging ant models list
ant --profile staging models list
```